**Will my existing Claude projects survive the move to the new version?**

*I'm on Max and heard Anthropic is migrating projects. I have months of chats and a few scheduled tasks in mine. Do I lose them? Do I get any warning?*

Nothing is lost or deleted. Anthropic has begun moving existing projects for some Pro, Max, and Ultra users to the new version of projects (beta), and your instructions, files, full chat history, and scheduled tasks all come across.

If you've used an existing project in the last 30 days, you'll get an email before the move. Other existing projects in chat and Cowork remain on the current version for now and will move as the rollout expands. Afterward, keep the original project: deleting it permanently deletes its chats, which then vanish from the new project too.